"I fixed the wording and sent it again, but I'm still blocked," writes a menu planner at a restaurant chain. The developer who maintains the chain's chat filter checks the claude.ai conversation and finds the original message, with its attached supplier spreadsheet, still at the top.

The filter is an AI security server for Inference hooks, which let a Claude Enterprise organization allow or deny prompts before inference. Each request carries the whole conversation, so a corrected copy sent as a new message leaves the denied text in place.

In claude.ai, including Claude Desktop and the mobile apps, the planner should edit the denied message or an earlier one. Starting a new chat works too. One catch applies on the web and in Claude Desktop: the edit resends the message's attachments unless the user removes them, so an offending spreadsheet has to be removed during the edit.